**Handover note: who can see and change our memory store**

You are taking over a memory store on Claude Platform on AWS. A store holds individual memories and a version history, and AWS IAM actions with the `aws-external-anthropic` prefix decide who can reach it. Here is how I sort the principals.

*Those who can find or make stores.* `ListMemoryStores` authorizes `GET /v1/memory_stores`, `CreateMemoryStore` authorizes `POST /v1/memory_stores`, and `UpdateMemoryStore` authorizes `POST /v1/memory_stores/{id}`. Environments and vaults follow the same layout: `ListEnvironments`, `CreateEnvironment` and `UpdateEnvironment` under `/v1/environments`, and `ListVaults`, `CreateVault` and `UpdateVault` under `/v1/vaults`.

*Those who can read the contents.* This group is larger than it first appears. `GetMemoryStore` covers the metadata, every memory and the history:

```text
GET /v1/memory_stores/{id}
GET /v1/memory_stores/{id}/memories
GET /v1/memory_stores/{id}/memories/{id}
GET /v1/memory_stores/{id}/memory_versions
GET /v1/memory_stores/{id}/memory_versions/{id}
```

Three managed policies include the action through their `Get*` wildcards: `AnthropicReadOnlyAccess`, `AnthropicInferenceAccess` and `AnthropicLimitedAccess`. Count anyone attached to one of them as a reader of the store.

*Those who can write through the store's own routes.* Four actions cover all writes under `/v1/memory_stores`: `CreateMemoryStore`, `UpdateMemoryStore`, `ArchiveMemoryStore` and `DeleteMemoryStore`.

*Those who can write through a session.* A principal that holds `CreateSession` can attach the store to a session with `read_write` access, and that access level is the default. The session's agent can then write to the store. Denying the four memory store actions above does not close this path, so include holders of `CreateSession` when you list who can change the store.